**A gateway that treats every 404 as a typo**

Warehouse pickers talk to a voice assistant through the company's gateway, which labels any 404 "bad URL" and drops the request. After lunch breaks, pickers get silence.

The assistant uses message threads on the Claude API (beta, header `message-threads-2026-08-12`), which keep a conversation on the server for a short time. There, a 404 with `error.type` `not_found_error` and the code `thread_not_found` means the API can't continue the thread. The recovery is a replay: send the full conversation, new messages included, in a new request with `system`, `tools`, and `"thread": {"type": "create"}`.

It is the only 404 among the five thread error codes. These four arrive as 400 errors with `error.type` `invalid_request_error`:

- `thread_fingerprint_mismatch`
- `thread_already_continued`
- `thread_continue_in_flight`
- `thread_unsupported_request`

Have the gateway pass the error body through so that the client can read the code and replay.